**Too much boilerplate around Claude tool calls**

*Half my file is plumbing: check for `tool_use`, run the function, format the result, resend, retry. Surely there's a shortcut in Anthropic's SDK?*

There is, and it is called the tool runner. For most Claude tool use cases it is the simpler option: the SDK executes your tools and manages the `tool_use` loop, the result formatting and the retries, so you write much less code than with manual handling on the Messages API.

Check one thing before you refactor. The tool runner does not support async tools, where a tool call can still be running after Claude's response has ended. A basic hand-written loop does not support them either. If any of your tools are async, build an async tool loop designed for them.